**If I deny certain models and files in managed settings, does that also apply when a developer calls the API from their own script?**

No. Managed settings, the policy an organization deploys to developers' machines, bind Claude Code only. A developer who calls the API from another tool isn't under them.

In practice, a key such as `deniedModels` or a deny rule such as `Read(./.env)` governs what happens in Claude Code. A separate program that sends its own API requests isn't subject to either one, even on a machine where the managed policy is in force. Treat managed settings as a control over Claude Code rather than over all API use on the device.